**Worked Example: Reviewing a Client Before Filing with the Dext Connector**

Suppose a bookkeeper at a UK practice has returns coming up and uses the Dext connector, which brings Dext practice data into Claude and answers from live Dext data.

**Step 1: Find the problems.** The bookkeeper starts with a question from the connector's marketplace listing: "which clients have high-severity data health issues?" The data health features surface active insights by severity and allow workflow checks to be reviewed.

**Step 2: Check the account setup.** For one flagged client, the bookkeeper asks whether the critical accounts are configured correctly. The listing names these as PAYE, dividends, DLA and entertainment, and presents the check as one to make before filing.

**Step 3: Look at the tax positions.** A second listed question widens the view: "what's the VAT position for my practice this quarter?" The UK tax prep features supply VAT return summaries with tax-code breakdowns. They also give Corporation Tax estimates for an accounting period, P11D requirement checks, and assets eligible for Annual Investment Allowance.

**Step 4: Go to the underlying records.** The connector's tax and ledger tools are:

```
get_vat_return
get_ct_estimate
list_invoices
invoice_lookup
list_aged_payables
list_aged_receivables
list_assets
list_journals
list_wages_journals
get_xero_bank_balances
```

**Step 5: File elsewhere.** The listing says that the connector does not file returns or post journals, so the bookkeeper makes any correction and the submission outside it.